While wiring a travel-itinerary app to a hosted flight-search tool server, a developer writes down the server's address and token in her Claude request. She then looks for a place in that same object to choose which tools are on, and finds none.

The MCP connector, a beta feature that links the Messages API to remote Model Context Protocol (MCP) servers, splits the job into two components. The MCP server definition in the `mcp_servers` array holds connection details: URL and authentication. The MCP toolset in the `tools` array configures which tools are enabled and how.

```json
{
  "mcp_servers": [
    {
      "type": "url",
      "url": "https://example-server.modelcontextprotocol.io/sse",
      "name": "flights",
      "authorization_token": "YOUR_TOKEN"
    }
  ],
  "tools": [{"type": "mcp_toolset", "mcp_server_name": "flights"}]
}
```

In this request fragment, the name `flights` ties the two parts together. Her tool choices go in the toolset.